**Which plugin reads show up in the Activity Feed**

Most reads against the Plugins API, the Admin API surface for Claude Enterprise plugins and marketplaces, leave no entry in the Compliance API's Activity Feed. Enumerating versions, installation settings or shares goes unrecorded, for example. A single read can be logged: fetching a plugin's files when the plugin comes from a member's personal marketplace. To find those downloads in the feed, look for `claude_plugin_archive_accessed`.